To check whether a member has opened their own plugin to everyone in a Claude Enterprise organization, filter its shares with `target_type` and look for `organization`. The other recipient types are `rbac_group`, meaning a group, and `organization_member`, meaning one named person. An Enterprise Admin API key with `read:plugins` is enough, and entries arrive in descending `granted_at` order. The Plugins API endpoint for this is `GET /v1/organizations/plugins/{plugin_id}/shares`.